Amara organizes a neighborhood running club whose sign-up app was made with Lovable. Ahead of a group event she wants a list of everyone who has registered, and she is working in Claude Code.

The command for this in the Lovable plugin is `/lovable:db`, which manages a Lovable project's Cloud Postgres database. She can run it with a request such as "show me all users in my app's database". The command does four kinds of work: it checks database status, provisions new databases, runs SQL queries, and retrieves connection info. Her member list falls under queries. If she later asked for something that writes data or alters the schema, meaning the database's structure, the plugin would ask her to confirm before executing that SQL.